**Q: I've gathered a pile of clearly awful posts to develop my Claude moderation system with. Is that enough preparation?**

Not yet, because you have only one side. Before developing a content moderation solution with Claude, create examples of content that should be flagged and also of content that should not be flagged.

Clear-cut cases aren't sufficient either. Include edge cases and challenging scenarios that a moderation system might struggle with. "I hate Mondays." is an allowed comment even though it contains the word "hate," and "It is a great time to invest in gold!" is allowed while a fake gift card prize message is not.

Once both sets exist, review them to create a well-defined list of moderation categories. The examples come first, and the categories are derived from them.